Sending a contract straight out for signature from Anthropic's legal plugin depends on having an e-signature tool connected, which the plugin marks with the placeholder `~~e-signature`. Under that condition, Claude is instructed to build the envelope or request, arrange signing fields and their order, insert initials or date fields where required, and dispatch it. Those instructions come from Step 4, Route for Signature, of the /signature-request skill in anthropics/knowledge-work-plugins.